Developers on Naomi's team report that long Claude Code responses break off whenever the Claude apps gateway is redeployed on Kubernetes. The gateway log shows warnings containing `drain window over after`.

On `SIGTERM`, gateway v2.1.274 or later lets in-flight requests finish within a drain window, 25 seconds by default, and these streams need longer. On Kubernetes and Amazon ECS, two values must be raised together:

* **The drain window**: set the `CLAUDE_GATEWAY_DRAIN_TIMEOUT_MS` environment variable on the gateway container to a positive whole number of milliseconds, such as `110000`.
* **The orchestrator's grace period**: `terminationGracePeriodSeconds` on Kubernetes, or `stopTimeout` on Amazon ECS.

The grace period must be at least 5 seconds longer than the drain window. Naomi has no `preStop` hook, whose duration would be added, so she pairs `110000` with a `terminationGracePeriodSeconds` of 115.